**Reviewing a coworker's pager for Compliance API user preferences. What should I check before approving it?**

Four things matter on this beta, Claude Enterprise-only endpoint. First, `limit` must not exceed 100; it defaults to 20. Second, the `next_page` token goes into `page` exactly as received. Third, every request repeats the same `include_unset` and `user_ids[]` values, because a mismatch returns 400 Bad Request. Fourth, the exit test is `next_page` being `null`, which coincides with `has_more` being `false`. Reject any exit based on result count: short pages and even empty pages can have more behind them.

A follow-up request in a full-member listing, with the previous token in `$NEXT_PAGE`:

```bash
curl --fail-with-body -sS -G \
  "https://api.anthropic.com/v1/compliance/organizations/91012d09-e48b-438e-a489-1bebfd8fa6f9/user_preferences" \
  -H "x-api-key: $ANTHROPIC_COMPLIANCE_ACCESS_KEY" \
  -H "anthropic-version: 2026-10-21" \
  --data-urlencode "limit=100" \
  --data-urlencode "include_unset=true" \
  --data-urlencode "page=$NEXT_PAGE"
```